Anthropic's ad-manager skill, in its Small Business plugin, gives four reasons ad platforms report more conversions than a CRM (customer relationship management system). View-through conversions count someone who saw the ad, did not click and bought later. Cross-device attribution captures activity the CRM cannot see. Attribution windows are often 7 days after a click and 1 day after a view. Finally, each platform claims the same conversion when a customer touched several ads.